**The integrations inventory stopped updating**

At an architecture firm, a developer wrote a script that lists the add-ons and connected tools in the firm's Claude organization, along with staff requests for new connections. It ran every morning until an admin turned off the Compliance API. The key is unchanged, and the developer is tempted to replace it.

The script reads plugins, connectors, and connector requests through the Admin API with a key that holds the `read:compliance_org_data` scope. A scope is a permission carried by a key. While the Compliance API is off, keys can't use `read:compliance_org_data` to read those three kinds of data through the Admin API. The restriction follows the state of the Compliance API, so a fresh key with that scope would meet it too.

After the **Compliance API** toggle is back on, keys can read plugins, connectors, and connector requests again.